**Anthropic's AI for Science program**

AI for Science is an Anthropic program that gives researchers free API credits. One lab featured through it appears in the Claude Academy course AI Fluency for Scientists (beta): a university group that asked Claude which genes should be studied in a screen for primary cilia, the antenna-like structures on cells.